`certificates.caSecret` is the Helm value that names the Secret holding your certificate authority (CA) under the "Your own CA" option for a Claude Enterprise MCP tunnel. Set it once you and an Owner have added the new CA to the tunnel. This block replaces the existing `certificates` block in `values.yaml`:

```yaml
certificates:
  caSecret: tunnel-ca
```

Then, in the directory with the `ca.crt` and `ca.key` to deploy, create the Secret for the setup component:

```bash
kubectl -n mcp-tunnel create secret generic tunnel-ca \
  --from-file=ca.crt --from-file=ca.key
```

The namespace here follows the install name `mcp-tunnel`.